**Q: In Python I usually pass None for optional arguments. So `system=None` should be fine when there's no system prompt, right?**

No, that habit doesn't carry over here. The Claude API doesn't accept `system=None`. Your call to `client.messages.create` should contain the `system` parameter only when you actually have a system prompt (the instruction string that guides how Claude responds) to send, and omit it otherwise.

A simple approach is to collect the arguments in a dictionary and add the key conditionally:

```python
params = {
    "model": model,
    "max_tokens": 1000,
    "messages": messages,
}

if system:
    params["system"] = system

message = client.messages.create(**params)
```

Your own variable `system` can still hold `None`. The `if` check keeps that value from reaching the API.